Telling Claude how many places matched, and requesting extra context, is the example way to answer an ambiguous replacement. With three matching locations the text reads "Error: Found 3 matches for replacement text. Please provide more context to make a unique match." Your application sends it as a failed tool result inside a user message:

```json
{
  "role": "user",
  "content": [
    {
      "type": "tool_result",
      "tool_use_id": "toolu_01A09q90qw90lq917835lq9",
      "content": "Error: Found 3 matches for replacement text. Please provide more context to make a unique match.",
      "is_error": true
    }
  ]
}
```

This handles multiple matches for `str_replace`, a command of the Claude API's text editor tool, `str_replace_based_edit_tool`.